**Why MCP list results stopped depending on the connection**

Under revision 2026-07-28 of the Model Context Protocol (MCP) specification, the connection a client uses does not change what it gets from `tools/list`, `resources/list` or `prompts/list`. This behavior came from SEP-2567, which that revision adopted. The proposal took protocol-level sessions out of the Streamable HTTP transport, and the header associated with them, `Mcp-Session-Id`, was dropped at the same time.